After adding a rule that refuses prompts containing unannounced menu items, a developer at a restaurant group starts sketching a call to tell Anthropic about each refusal, so that the blocks show up outside his own logs.

He can discard the sketch. His server is an AI security server for Inference hooks (available only to Claude Enterprise organizations), the HTTPS service that Anthropic calls for an allow or deny verdict on each governed request. Every time it denies a request, Anthropic records a compliance activity named `inference_hooks_request_denied` in the Activity Feed. The activity carries the `reference_id` that his server returned, so he can match it to his own record.

The feed has one gap. If sustained webhook failures trip the circuit breaker, Anthropic stops contacting the server and records no per-request Inference hooks activities. The `inference_hooks_circuit_breaker_tripped` activity is then the feed's only record of that window.